**Core packages gain nothing from a vertical's component**

No core package in the anthropics/commerce-agents repo receives an addition for the sake of a travel, telecom or entertainment UI component. The types that such a component uses and the card that displays it both stay with the vertical they serve. This is true of all seven of the repo's vertical components, from `occupancy.py` in travel to `venue_map.py` in entertainment, which are its `PresentationExtension` examples.